**Example Dockerfile for the self-hosted Agent Proxy**

The example Dockerfile for Claude Code's self-hosted Agent Proxy (public beta) builds an image for its Kubernetes pod. It starts from `debian:bookworm-slim`, adds `ca-certificates` and `curl`, downloads Claude Code to `/usr/local/bin/claude`, creates the user `agent-proxy` (UID 10001), and runs the proxy. For Arm nodes, change `linux-x64` to `linux-arm64`.

```dockerfile
FROM debian:bookworm-slim
ARG CLAUDE_CODE_VERSION
RUN apt-get update && apt-get install -y --no-install-recommends ca-certificates curl \
 && rm -rf /var/lib/apt/lists/*
RUN curl -fsSL "https://downloads.claude.ai/claude-code-releases/${CLAUDE_CODE_VERSION:?set with --build-arg CLAUDE_CODE_VERSION}/linux-x64/claude" \
      -o /usr/local/bin/claude && chmod 755 /usr/local/bin/claude
RUN useradd --uid 10001 --user-group --create-home --home-dir /var/lib/agent-proxy agent-proxy
ENV DISABLE_AUTOUPDATER=1
USER 10001:10001
ENTRYPOINT ["/usr/local/bin/claude", "self-hosted-agent-proxy", "run"]
```